Picture a PHP or C# shop whose self-hosted Claude Managed Agents sessions need a memory store. Those two SDKs won't mount it, the Java, Ruby and Rust SDKs won't either, and falling back on the `ant` CLI worker leaves the same gap. The worker has to be `EnvironmentWorker` from the Python, TypeScript or Go SDK. Even then the platform matters, because self-hosted memory stores are unavailable on both Claude Models on Google Cloud (Anthropic managed) and Claude Platform on AWS.